# Worked example: which tool results can supply URLs to `web_fetch`?

An engineer uses the `anthropic_beta_agent` data source, part of the public beta Anthropic Terraform provider, to read a Claude Managed Agents agent. The agent has a custom tool, and the engineer wants to know whether `web_fetch` may fetch URLs found in tool results.

**Locating the attribute.** The config at `tools.agent_toolset_20260401.configs.web_fetch` offers six read-only attributes. Two are lists of strings, `allowed_domains` and `blocked_domains`. One is a Boolean, `enabled`, and one is a Number, `max_content_tokens`. The remaining two are nested: `permission_policy` and `url_sources`. The question concerns where URLs come from, so the engineer opens `url_sources`.

**The custom tool.** Custom tools fall under `client_tool_results`, which says which custom tools' results contribute URLs that may be fetched. Suppose that the engineer finds it null. It was not set, so the results of every custom tool are allowed as sources, including this agent's custom tool.

**The search and fetch tools.** Results from web_search and from web_fetch itself fall under `server_tool_results`, which says which of those two tools' results contribute URLs that may be fetched. Suppose that it is null too. An unset value allows both tools' results.

**Conclusion.** With both attributes null, neither one excludes any tool's results as a source of URLs. The engineer notes that this answer covers only these two attributes, and reads `enabled`, `allowed_domains`, `blocked_domains` and `permission_policy` separately to see the rest of the `web_fetch` config.